**Self-check: the Claude Message Batches API in Go, with answers**

These exercises concern the Message Batches API, which processes groups of Messages API requests asynchronously, as used from the Go SDK.

**1. A batch holds 60,000 requests and measures 300 MB. Is it within the limits?**
No. One batch may hold up to 100,000 requests or 256 MB. The count is fine, but the size is over, so the work must be divided.

**2. Which of these can a batch request use: images, tools, caching, `fallbacks`, the wait tool?**
Images (vision), tools and caching work, like most Messages API features. `fallbacks` cannot be set, and neither can `stream`, `speed` or `max_tokens: 0`. The wait tool is excluded because async tools are unavailable in batches, which also rules out `status` on a `tool_result`.

**3. Write the call that creates a one-request batch for `claude-opus-5-6`.**

```go
batch, err := client.Messages.Batches.New(ctx, anthropic.MessageBatchNewParams{
    Requests: []anthropic.MessageBatchNewParamsRequest{{
        CustomID: "quiz-1",
        Params: anthropic.MessageBatchNewParamsRequestParams{
            Model:     "claude-opus-5-6",
            MaxTokens: 16000,
            Messages: []anthropic.MessageParam{
                anthropic.NewUserMessage(anthropic.NewTextBlock("Explain tides briefly")),
            },
        },
    }},
})
```

It yields a batch with `ID` and `ProcessingStatus` fields, along with an error to check.

**4. Given `r`, an `anthropic.MessageBatchSucceededResult`, print the reply.**

```go
for _, block := range r.Message.Content {
    if text, ok := block.AsAny().(anthropic.TextBlock); ok {
        fmt.Println(text.Text)
    }
}
```

The loop visits each content block, keeps those that assert to `anthropic.TextBlock`, and prints their `Text`.